Owen designs the interface for a Windows app that hosts remote cooking classes. He needs a label for each state a recording can be in and asks the developers for the list.

The app uses cloud recording in the Zoom Video SDK, which reports state through `RecordingStatus` values. The Windows example in the partner-built Zoom plugin, in Anthropic's knowledge-work-plugins repository, handles five of them. `RecordingStatus_Start` means recording has started, `RecordingStatus_Stop` means it has stopped, and `RecordingStatus_Pause` means it is paused. `RecordingStatus_Connecting` covers connecting to the recording service. `RecordingStatus_DiskFull` means recording stopped because the disk is full:

```cpp
case RecordingStatus_DiskFull:
    std::cout << "Recording stopped - disk full!" << std::endl;
    m_isRecording = false;
    break;
```

Owen can write five labels, keeping the disk-full message distinct from an ordinary stop. The example's `switch` also has a `default` branch that prints any other status value.